`user_provided_template` is an object in `intervention_metadata.json`, the metadata file of the clinical-trial-protocol skill in Anthropic's anthropics/healthcare GitHub repository. It records whether the user supplied a custom protocol template and has four fields:

```json
"user_provided_template": {
  "provided": true or false,
  "file_path": "Full path to the user-provided template file (if provided)",
  "file_name": "Original filename (if provided)",
  "notes": "Any notes about the template source"
}
```

If the user skipped the template upload, `provided` is set to `false`, and `file_path` and `file_name` are omitted.